`ant apply .` begins the one-time manual setup of the self-hosted Docker demo in Anthropic's claude-quickstarts repository. Run from the demo's directory, it creates the self-hosted environment and the agent, and records their IDs in `claude-lock.json`. Next, `.env.example` is copied to `.env`. The last step takes place in the Console: open Environments, select the new environment, go to Keys, mint a key, and set it as `ANTHROPIC_ENVIRONMENT_KEY=` in `.env`.

```sh
ant apply .
cp .env.example .env
```